A worker is what runs a blank agent's built-in tools, such as `bash`, on a self-hosted Claude Managed Agents server. Workers poll environments, so when you start a session, select an environment that a worker is polling. If there is no worker, the agent's first tool call waits until one runs it.